Key expiration is a setting chosen when a Console Admin API key is created, and it enforces rotation of that key. It suits a service that calls the Usage and Cost Analytics API (beta), Claude Platform's interface for an organization's historical token usage and cost. Any Admin API key used with those endpoints should belong to the collecting service alone, be kept in a secrets manager, and be rotated regularly.